# Decision guide: where to make an administrative change in Claude for Government

Claude for Government has a tenant level, which covers the agency's whole deployment, and an organization level beneath it. The right place for a change depends on its purpose.

**You want users and groups to come from your identity provider.** Connect directory sync, also called SCIM provisioning. It is not required. With it, you import users and groups, route the groups to organizations, and then map them to seat tiers (which set model access) and roles (which set what a person manages).

**You want a person's role or seat tier to change for good, and sync is connected.** Edit the group in the identity provider, or adjust the group mappings. A manual edit in the portal can be overwritten, because the directory is the source of truth for as long as sync is connected.

**You need to know which seat tiers you can assign, or you need a new one.** Open **Tiers** in the organization to see those available. Creating your own tier depends on the tenant, which can allow it.

**You want a product or feature on for some members only.** Use **Product availability** on the **Config** page, and select the directory group in the scope bar. An organization can, for instance, switch Code in Claude Desktop off overall and back on for a single group.

**You want one value enforced in every organization.** This takes a tenant administrator. On Config in the tenant view, set the value, choose **Must use this value**, and save. The Claude Desktop banner and its text under **Appearance** can be locked this way, after which organizations see the lock and cannot edit the banner.